**Q: Can my action handler in the Claude Agent SDK email-agent demo just return `true` when it finishes?**

No. The handler, the async TypeScript function that executes a one-click action, resolves to an `ActionResult` object. Two fields are required: `success`, a boolean saying whether the action succeeded, and `message`, a human-readable description of the result.

Three more fields are optional. `data` carries structured data as a `Record<string, any>`. `suggestedActions` is an array of `ActionInstance` objects (templates with their parameters filled in) offered as follow-ups. `refreshInbox` is a boolean that says whether to refresh the inbox after the action.

```typescript
return {
  success: true,
  message: "Archived old newsletters",
  data: { archived: 12 },
  refreshInbox: true
};
```